**Q: We've audited our Claude prompt byte by byte and it's stable, yet the cache hit rate is poor. We do run traffic through several workspaces. Could that matter?**

Yes, and it's worth checking before you blame the prompt. On the Claude API, Claude Platform on AWS and Microsoft Foundry, prompt caches are isolated per workspace. When requests with the same prompt are spread over several workspaces, each workspace writes its own entry and reads only its own, which lowers the hit rate even with a perfectly stable prefix.

The boundary is different on Amazon Bedrock and Google Cloud, where isolation is per organization. On none of these platforms is a cache entry shared between organizations.